A city library system wants Claude to look up catalog records but never edit them. During a review, the developer sees `"read_only": true` on the catalog login and ticks the requirement off.

The check proves nothing about edits. The login is a credential in a Claude Tag Bundle, and in the Claude Tag API (beta, Claude Enterprise organizations only) `read_only` describes what the API can change, not what Claude can do. A value of `true` means that the API can read the credential but answers an update or delete with `400` and `credential_read_only`, so people manage it in claude.ai.

The flag is no evidence that Claude is confined to lookups in the catalog. To restrict what the login allows, the developer should limit the secret's permissions at the catalog service itself.